**What SEP-2243 does**

SEP-2243, a Model Context Protocol (MCP) proposal created on 2026-02-04 and now Final, copies key fields of the JSON-RPC payload into standard HTTP headers on the Streamable HTTP transport. With routing and context information exposed in headers, network intermediaries such as load balancers, proxies and observability tools can route and process MCP traffic without deep packet inspection, meaning without digging into the request body. The stated benefits are lower latency and less computational overhead. The current MCP specification governs any later changes to this design.